Extended thinking has no rules of its own for four things on Claude Platform: thinking blocks, their display, streaming, and billing. In each of these areas, the deprecated setting (thinking type `"enabled"` with `budget_tokens`) follows the rules that adaptive thinking follows. Tool use is shared ground as well. The platform's rules for thinking with tool use apply to an extended thinking request, in addition to the turn structure rules for extended thinking.